**Where a Claude Tag thread's work lives**

Claude Tag is Claude working in Slack, where people mention `@Claude` in channels and direct messages. A thread's session runs on a machine called the sandbox, an isolated workspace where Claude does the thread's work. Work that exists only in the sandbox can be lost in two ways.

The first is a disconnect: the machine stops partway through a turn, so the step Claude was on may not have finished. Claude reports this in the thread with a message that begins "I got disconnected partway through and may not have finished" or "I lost my connection". The rest of the message either says that Claude is recovering on its own and how long to wait before mentioning it, or asks for a mention so that it can start again. These messages appear only in threads where a person is working with Claude, direct-message threads included. A channel that Claude is only watching gets none, and a routine doesn't post one either.

The second is inactivity. After a period without activity the workspace is recycled, and the symptom is that Claude can't find files or drafts it made earlier in the thread.

In both cases, the location of the work decides whether it survives. A pushed branch, an opened pull request and anything posted into the thread remain, and after a disconnect the thread's conversation is intact as well. The two losses differ in certainty. After a disconnect, files and drafts held only on the stopped machine may not carry over to a fresh one. After recycling, files held only in the workspace are gone, and the fix is to ask Claude to recreate them.